**Q: Cowork on Linux is asking for a kernel module called vhost_vsock. Quickest way to get going?**

When the Claude desktop app on Linux (beta) shows "Cowork requires the `vhost_vsock` kernel module", load the module by hand:

```bash
sudo modprobe vhost_vsock
```

Restart the app afterwards, because it tests Cowork's requirements once at launch. Be aware that `modprobe` loads the module for the current boot only; loading it on every boot takes a separate entry in `/etc/modules-load.d/vhost_vsock.conf`.

A different case has no manual fix. If `/dev/vhost-vsock` is missing and your running kernel has no module directory under `/lib/modules`, which is common on ChromeOS and in container-based environments, Cowork reports that the kernel lacks the virtualization support it needs.